If the latency guide in the claude-api skill says one thing about a Claude API header and a page fetched moments ago says another, the fetched page is the one to follow. The same precedence covers prices, limits, parameters and availability, all of which can change and so must be read from a page retrieved during the session instead of recalled. To make the lookup direct, every lever (latency technique) in `/claude-api latency-optimize` points to its own row in the skill's live-sources list.